**Total beginner here. How do I get Claude to build me a custom tracker page? Is there a special place to start?**

Any Claude conversation works as the starting point for a custom artifact, the interactive page that Claude builds from scratch for your request. First, say what it's for and what problem gets in the way, for example: "I want one place to see which launch tasks are behind, because right now they're spread across three spreadsheets." Next, let Claude interview you. It often asks a few questions first, such as who will use the page and what it needs to show, and if it doesn't, ask it to. When the idea is clear, request the build directly: "Build this as an artifact."